Halfway through a long checklist of permissions, a developer at an online tutoring service wonders whether there is a shorter route. Her security audit tool for Claude Enterprise has to list members, invites, roles and groups, read the activity history, and inventory the plugins. It never writes.

One scope on an Enterprise Admin API key handles all three areas. `read:org_audit`, a read-only scope meant for security audits, can call:

* every read endpoint of Admin API user management
* every read endpoint of the Compliance API
* every `GET` endpoint of the Plugins API

She asks the primary owner for the key, because nobody else can create one with this scope. The breadth has a consequence: where the Compliance API is enabled, the same key reads members' chats, files, projects, artifacts and session transcripts. The Spend Limits API and the analytics APIs stay outside its coverage.